A safety coordinator at a foundry worries that a compact morning report could bury a machine that must not be restarted beneath notes about data timing.

The morning-plant-pulse skill in the Claude for Manufacturing plugin always puts a Safety section on its short Operations page, the one-file-per-day report. The section lists each machine to lock out, each diagnosis record that is safety-flagged or blocked for a missing flag, why a seized machine may be missing, and the standing lockout line (`lockout` in `compute-engine.md`).

Safety sits directly after the header and above the freshness line, as it does on the full Operations page. The reason is that the safety rule in step 7 of the daily-production-report skill outranks every other ordering rule. The coordinator can look in the same place each morning, since the section always appears.